**Who's allowed to tell Claude to change a page that Claude Tag published from our Slack channel? And can I switch that off?**

Two different permissions are involved. Anyone who can open the page can comment on it. Sending a comment to Claude, with **Send to Claude** or an `@claude` mention, is open to anyone who can post in the source Slack channel. So commenting follows access to the page, while directing a comment to Claude follows posting rights in the channel.

You can switch it off for a given page. Ask Claude in the Slack thread to stop watching that page, and comments on it stop reaching Claude. A message in the Slack thread still reaches Claude afterward.